**Where should a periodic reminder go now?**

The answer depends on how complex the application is. A very long conversation can simply place the reminder in the user turn. An agentic system with more moving parts can consider adding it during context compaction, or offering and encouraging context-holding tools based on a heuristic like turn count. The goal, periodically refreshing or injecting context, is called context hydration. It was once done with prefilled assistant text, but Claude 4.6 and later models and Claude Mythos Preview return a 400 error when the last assistant turn is prefilled.